Logs from a hotel concierge chatbot on Claude Haiku 4.5 show something odd: a guest types "thanks, bye," and the response still contains reasoning ahead of the reply. The developer suspects a bug.

It is expected behavior. The bot's requests set `thinking.type` to `"enabled"` with `budget_tokens`, which is extended thinking, a deprecated Messages API setting for earlier models. Under it, Claude Haiku 4.5 and the other supported models think at the start of every assistant turn, whether the request is difficult or trivial.

Nothing special is needed to process these responses. Thinking blocks, summaries, signatures and billing behave just as they do for all thinking on Claude Platform. To see what a short goodbye consumed, the developer can read `usage.output_tokens_details.thinking_tokens`, which reports the thinking tokens used.